Within 30 minutes of its launch, Claude Sonnet 4.6 was live on the Athena Intelligence platform, and the switch involved no downtime, re-prompting or retraining. Anthropic's case study explains that Athena's integration with Claude's API contains no code specific to one model. A version change is therefore a configuration update in which the team validates against its test suite, changes the model pointer and deploys. Athena CEO Brendon Geils credited Claude's out-of-the-box instruction-following, saying the company had never needed brittle fine-tuned layers.